A fresh signing key for workers' tokens is created when a self-hosted Claude Managed Agents server starts after the stored key has been deleted. Rely on this after a restore if you changed the key since the backup, since the restored database contains the earlier one. From the old Compose directory on Docker Compose:

```bash
echo "DELETE FROM store_config WHERE key = 'worker_token_key';" \
 | docker compose exec -T postgres sh -c 'psql -U "$POSTGRES_USER" -d "$POSTGRES_DB"'
```

Kubernetes users issue the same `DELETE` for `worker_token_key` on `<database>`, logged in as `<role>`.